**Oops, I sent a batch of requests to Claude with the wrong prompt and it's already running. I think I can still call it off as long as it hasn't finished. Is that right?**

That's right. The Claude API lets you cancel a Message Batch any time before processing ends, so a batch that is still running qualifies. The endpoint is Cancel a Message Batch, which takes a POST request with the batch's ID in the path:

```
POST /v1/messages/batches/{message_batch_id}/cancel
```

Cancellation is a separate operation from deletion, which uses `DELETE /v1/messages/batches/{message_batch_id}`. After you start a cancellation, the system may still complete in-progress requests that can't be interrupted.